**Telling which workspace a Claude API key belongs to**

Determining where an API key applies means reading its `scope` when the Admin API is called with Claude API version `2026-10-21`. An organization-scoped key shows `{"type": "organization"}` and carries no workspace ID. Any workspace-scoped key, even one in the default workspace, reports the real ID at `scope.workspace_id`. Listing, retrieving and updating keys no longer return a top-level `workspace_id`, although the list endpoint continues to accept `workspace_id` as a filter.